**The `login expires in 3 days` warning in Claude Code**

A message such as `login expires in 3 days` is Claude Code's notice that a stored claude.ai login is nearing its end. A stored login has two end dates, an earlier and a later one, and the warning starts appearing on the earlier date. Running `/login` at the Claude Code prompt renews the login. The warning shows up only when a claude.ai login is the active credential, so a session authenticated with another credential, such as an API key, doesn't display it.